Fatima, a freelance developer, has just created her demo agent and environment, but the next step asks for identifiers she never wrote down, plus a key she does not have yet.

In the webhook demo of anthropics/claude-quickstarts (`managed-agents/self-hosted-sandboxes/webhook-demo/`), `ant apply` stores the IDs in the lockfile `claude-lock.json`. Each ID is looked up by the path of the file that declares the resource, so `jq` can extract it:

```sh
jq -r '.resources["./environments/webhook-demo.yaml"].id' claude-lock.json
jq -r '.resources["./agents/webhook-demo.md"].id' claude-lock.json
```

The first command prints the `env_...` ID of the environment, and the second prints the agent's ID. The environment key is a separate step: Fatima mints it in the Console by opening Environments, choosing that environment, and going to Keys. The Cloudflare Worker deploy later stores it as `ANTHROPIC_ENVIRONMENT_KEY`.